**Stopping the "Heads up" notes above the Claude Code prompt**

Short "Heads up" notes above the prompt input come from "You should know", an optional plugin built into Claude Code v2.1.287 and later. To stop them from a note itself, answer it with **Dismiss** directly. A `Dismissed.` line then offers **Turn off suggestions** for 20 seconds, but this path applies only when you didn't open **Learn more** beforehand. If that line is gone, turn the plugin off in the **Built-in** tab of `/plugin`, or enter this at the prompt:

```text
/plugin disable cc-plugin-you-should-know@builtin
```